Which feature generated a span settles its data-retention eligibility on Claude Platform. Spans produced through `/v1/messages`, the applicable endpoint, are eligible, subject to the restrictions on Covered Models. Spans from Claude Managed Agents are not, because that feature itself is ineligible. This is how OpenTelemetry API tracing, the export of Claude API spans to your OTLP endpoint, handles zero data retention (ZDR).